Grace runs a long-lived indexing daemon on a Linux workstation, and AI clients will reach it through a Unix domain socket. She has begun designing a length-prefix scheme to mark where each message ends.

The Model Context Protocol (MCP), revision 2026-07-28, recommends against inventing one. A custom transport that runs over a reliable bidirectional byte stream, such as Unix domain sockets or TCP, SHOULD reuse the stdio framing instead of defining a new one. Framing is the way messages are separated on the wire. The stdio binding is just newline-delimited JSON-RPC over a byte stream, and only its process-lifecycle rules are specific to standard streams.

Grace drops the length prefix and sends newline-delimited JSON-RPC messages over the socket. She takes the framing from stdio without its process-lifecycle rules, and she documents how connections are established and how requests are cancelled.